Marta published her wine-inventory MCP server to the open MCP Registry, then opened Claude and searched for it by name. Nothing came up, and a restaurant client who browsed for it found nothing either.

Only a listing in Anthropic's directory makes a connector discoverable inside Claude. Listings elsewhere, the MCP Registry included, have no such effect.

A directory connector, meaning an MCP server that Anthropic has reviewed and listed, can be found through browse, search and Suggested Connectors, where Claude recommends it in-chat. It appears as a named card with a logo. A custom connector, which someone adds by entering the server's URL, has no in-product discovery and is labeled as custom.

Marta's client can add her server by URL as a custom connector. For it to turn up in search, she needs to submit it through the directory submission form.